**What does auto mode in Claude Code actually do? Does it just approve everything?**

No. Auto mode removes the routine permission prompts, but it puts a check in their place. Claude Code routes each tool call through a classifier, a reviewing step that decides whether the action should go ahead. The classifier blocks what it judges to be irreversible, destructive, or aimed outside your environment.

In practice you stop clicking "approve" on everyday work, while risky actions are still stopped when the classifier judges them to fall into one of those three categories. What counts as "outside your environment" depends on what the classifier trusts, and you can adjust that through the `autoMode` settings block.